**Accessfy flagged a problem on my page. How do I get it corrected in my source file?**

Open the file in your editor and run `/fix`. That slash command belongs to the Accessfy Accessibility Checker – WCAG 2.2 plugin in the Claude marketplace, and it fixes an Accessfy finding, meaning an accessibility problem that Accessfy has reported, in whichever file is open in your editor. To make the change, `/fix` draws on the element evidence from the page. The plugin's `/audit` command is one place such findings come from, since it checks a web page or HTML file against WCAG 2.2, the Web Content Accessibility Guidelines.